**Voyage AI's model offering**

Voyage AI makes embedding models, which convert text into vectors of floating point numbers. The embeddings guide in Anthropic's Claude Cookbooks describes these models as "state of the art." It adds that Voyage offers two further kinds: models customized for specific industry domains, with finance and healthcare given as examples, and models that can be fine-tuned for a particular company.